Building AI agents for any domain, rather than only for coding, was the capability Anthropic wanted its Python SDK's name to convey. For that reason, release 0.1.0 retired the name Claude Code SDK and introduced the library as the Claude Agent SDK. Python releases numbered 0.0.x, such as 0.0.16 and 0.0.22, belong to the period under the older name, while 0.1.0 and later versions carry the Agent SDK name.